**Getting a 400 from the advisor tool: which model goes where?**

*I thought any two Claude models could be paired with the advisor tool, in either order. My request returns 400. What should I check?*

Check the pairing. The Claude API's beta advisor tool involves two roles. The executor is the model in the request's top-level model field, and the advisor is the model set on the tool definition. The advisor model must be >= the executor model, and an invalid pair returns a 400 error.

One valid arrangement uses `claude-sonnet-5-6` as the executor and `claude-opus-5-6` as the advisor. In the Go SDK, the executor goes in `Model` on `anthropic.BetaMessageNewParams`, while the advisor goes in `Model` on `anthropic.BetaAdvisorTool20260301Param`. Both fields share a name, so confirm that you haven't swapped the values.